**Who controls the list of reachable sites in Claude Science**

A genomics researcher tells Tomás, the lab's IT lead, that she used to maintain her own list of permitted websites in the standalone Claude Science desktop app. She asks whether that list has become an organization-wide matter.

Tomás can check the Compliance API. In the results of `GET /v1/compliance/activities`, he looks through the `updates` array of `ClaudeOrganizationSettingsUpdated` activities for the type `claude_science_managed_network_allowlist_enabled`. That entry appears when someone changed the setting that puts the app's network allowlist under the organization's management instead of leaving each member to manage their own.

```json
{
  "type": "claude_science_managed_network_allowlist_enabled",
  "previous_value": false,
  "current_value": true
}
```

Each of `previous_value` and `current_value` is a boolean or null. The entry shown here would tell Tomás that the setting was switched on.